**Briefing: who Anthropic expects to use Claude's Research with Google Workspace**

Research, introduced in the Claude apps on April 15, 2025, lets Claude search a user's internal work context and the web, with the aim of speeding up decisions and action. The Google Workspace integration announced the same day supplies that internal context from email, calendar and documents. Anthropic offered five example uses, and each one pairs material the user already holds with material from outside.

**At work**

- *Marketing teams* planning a product launch can have Claude gather competitive intelligence from the web and pull product specs, positioning and strategy documents, producing a comprehensive launch plan.
- *Sales teams* preparing for a client meeting can get a detailed briefing document drawn from correspondence history, calendar invitations with meeting notes, and the latest updates about the prospect's company.
- *Engineers* designing a solution that must integrate with existing systems can have Claude analyze their design documents and system specifications together with external API documentation, implementation patterns and security best practices.

**Outside work**

- *University students* learning a new topic can work with Claude on learning materials and notes from past courses while it searches for the latest academic research, interactive learning resources and expert explanations. The result Anthropic describes is a personalized study plan.
- *Parents* organizing family life can have Claude scan emails and calendar events to highlight important commitments. Alongside this, it can search the web for updated school calendars, local community events and weather forecasts that might affect family plans.